Living outside the United States, or speaking a language other than English, does not rule out getting help from a crisis helpline. Such services operate in countries all over the world, and many of them, though not necessarily every one, respond in the local language. To see which services cover a particular region, a Claude user can visit the helpline directory at claude.findahelpline.com.